Adding two conflicting rows together, or keeping whichever has the larger value, would make a duplicate disappear without anyone seeing it happen. The data-consolidate reference in the Claude for Manufacturing plugin calls both moves wrong and notes that neither can be seen afterwards. Deciding which row is real belongs to the user, so the skill instructs Claude to show both rows in full and never choose one silently. This is why Class 8, "Duplicate key", is never corrected automatically.